Hiro's home-made escalation script crashes whenever the message that it is supposed to forward cannot be found, because it tries to read the subject of something that is not there. He is porting the script to the email-agent demo from `anthropics/claude-agent-sdk-demos` and wants a clean failure.

In that demo, an action is a one-click chat operation whose TypeScript `handler` receives a `context` object. Under the Actions Specification (v2), a handler fetches a single email with `context.emailAPI.getEmailById`. The `forward_bugs_to_engineering` example checks for a missing result before doing anything else with the email:

```typescript
const email = await context.emailAPI.getEmailById(emailId);

if (!email) {
  return {
    success: false,
    message: "Bug report email not found"
  };
}
```

With this early return, Hiro's handler never reaches the AI analysis, the sending or the labeling steps for an absent message, and it reports the reason in its `ActionResult`.